# One workflow-enabled agent in Python and in TypeScript

Teams that keep services in both languages can define the same Claude Managed Agents agent (beta) from either SDK. The agent below has dynamic workflows on: it can write a workflow, a program that runs many agents in phases, which the server carries out as a background workflow run.

Python (SDK 1.13.0 or later):

```python
agent = client.beta.agents.create(
    name="Contract Reviewer",
    model="claude-opus-5-6",
    system="You review contracts. When you're asked to review more than a few contracts, start a workflow run that reads them in parallel and combines the findings. Review one or two contracts yourself, without a run.",
    tools=[{"type": "agent_toolset_20260401",
            "default_config": {"permission_policy": {"type": "auto"}},
            "configs": [{"name": n, "enabled": False} for n in ("web_fetch", "web_search")]}],
    multiagent={"type": "multiagent_20261001", "workflows": {"type": "enabled"}},
)
```

TypeScript:

```typescript
const agent = await client.beta.agents.create({
  name: "Contract Reviewer",
  model: "claude-opus-5-6",
  system: "You review contracts. When you're asked to review more than a few contracts, start a workflow run that reads them in parallel and combines the findings. Review one or two contracts yourself, without a run.",
  tools: [{
    type: "agent_toolset_20260401",
    default_config: { permission_policy: { type: "auto" } },
    configs: [{ name: "web_fetch", enabled: false }, { name: "web_search", enabled: false }],
  }],
  multiagent: { type: "multiagent_20261001", workflows: { type: "enabled" } },
});
```

The field names match, including snake_case keys such as `default_config` and `permission_policy`. Python passes keyword arguments, while TypeScript awaits a call that takes one object. Both versions switch off `web_fetch` and `web_search`.

The `multiagent` line turns the feature on. It spells out `workflows` as enabled even though that is already the default for `multiagent_20261001`, which is the recommended habit.

The `system` line decides when the feature gets used. The agent starts a run when that prompt says the task calls for one, and good candidates are tasks with many pieces, work that parallelizes, and long jobs that should end sooner. Once a run is going, you follow it phase by phase and can open any of its threads.

Neither call applies to Amazon Bedrock, where `multiagent` takes only the `coordinator` type.